**Q: My handler grabs the first tool call in Claude's response and ignores the rest of it. One call per response is the rule, isn't it?**

That assumption will lose calls. Claude Platform has parallel tool use, meaning Claude can call several tools in one response.

Take a user who asks for stock levels in three warehouses. Claude may request all three lookups in a single response instead of spreading them across three. A handler that reads only the first would leave the other two unanswered.

Write your loop to go through every tool call in the response. For custom tools, the ones you define yourself, your code is what runs each requested call and returns its result.